# Auditing a repository by text search before switching to Claude Fable 5.2

Several Messages API settings that Claude Opus 5 accepts are rejected or unsupported on Claude Fable 5.2. A text search finds candidates:

```bash
grep -rnE 'disabled|content\[0\]|max_tokens|tool_choice|computer_20251124|advisor|strict|output_config' .
```

Treat each hit as follows.

- **`disabled`:** Delete `thinking: {type: "disabled"}`. Claude Fable 5.2 always thinks adaptively and answers that setting with a 400 error. Lower the effort level where token spend matters.
- **`content[0]` and `max_tokens`:** `thinking` blocks come first, so `content[0].text` is unreliable. Filter blocks by `type`. Recheck the `max_tokens` value, since it spans thinking and response text.
- **`tool_choice`:** The forced values `any` and `tool` produce a 400 error. Switch to `auto`, state in the prompt which tool to call, and mark tools `strict: true`. JSON outputs are the other replacement.
- **`computer_20251124`:** Only Amazon Bedrock still takes this computer use tool with Claude Fable 5.2, and all other platforms return a 400 error. Declare `computer_toolset_20260801` and adapt the agent loop to the toolset.
- **`advisor`:** The advisor tool (beta) pairs the main model, called the executor, with an advising model that has its own `model` value. A Claude Opus 5 executor allows several advisors, including Claude Opus 5 and Claude Fable 5.1. A Claude Fable 5.2 executor allows only `claude-fable-5-2` or `claude-mythos-5-2`, and anything else gets a 400 error.
- **`strict` and `output_config`:** These hits matter in organizations with customer-managed encryption keys (CMEK). Claude Opus 5 supports structured outputs there and Claude Fable 5.2 does not. Strip `strict: true` and `output_config.format`, then validate results in your code. The `tool_choice` fix shrinks accordingly under CMEK: `auto`, the instruction, and your own check of the tool input.